Before publishing a colleague's add-on to the team's shared catalog, Devraj wants a summary of what it would launch and which names it would claim.

Claude Code 2.1.333 extended its validation command for this. `claude plugin validate` now prints a `Runs` list of the commands and servers that a plugin's or marketplace's own files name. The list is drawn from what those files name, so that is its scope.

For mods, the plugin code that extends Claude Code through `$` calls, the JSON form adds more. It includes the names that a mod registers and puts a mark on calls that may register other names.

```bash
claude plugin validate
claude plugin validate --json
```

Devraj reads `Runs` from the first command and the registered names from the second, then looks closer at any marked call.